**Design note: moving the sampling tool loop to the MCP client**

Under SEP-1577 (Sampling With Tools, created 2025-09-30), a Model Context Protocol (MCP) server runs its own agentic loop: it sends `sampling/createMessage` to the client, calls the tools the model asks for, and injects the results into follow-up sampling calls. The SEP described two ways the client could take that loop over. Both were possible follow-ups outside its scope.

*Variant 1: tools of the requesting server only.* The server would allowlist its own tools in the sampling request using a dedicated definition:

```typescript
{
  type: "server-tool"; // MCP tool from same server.
  name: string;
}
```

The client would then make the calls, and the server would no longer call tools or inject results itself. The SEP regarded this as safe because it is limited to that server's tools. Propagating the mcp-session-id would also keep server-side session context and caching usable.

*Variant 2: tools of any other MCP server.* This sounds similar but technically needs no spec change, since a client could do it as an implementation detail of its sampling support. The end user would allowlist tools without the server asking for anything, for example in a tool selection UI within the sampling approval flow, with same-server tools enabled automatically. If servers were to get some control, the SEP floated a hypothetical parameter, possibly close to what `includeContext` = thisServer / allServers was meant to do:

```
CreateMessageRequest.params.allowImplicitToolCalls = "none" | "thisServer" | "allServers"
```

The second variant carries high potential for privacy leaks or abuse, and a classifier might be needed. A user who approves delegation of Gmail MCP tools by mistake gives the server access to private emails through sampling.